**Quick sanity check: removing an external key config in the Claude API is a DELETE on the same path I'd use to fetch it?**

That's correct. Delete External Key in the Claude API uses the DELETE method on the path that identifies one external key config:

```
DELETE /v1/organizations/external_keys/{external_key_id}
```

This is the same path that Get External Key calls with GET and that Update External Key calls with POST, so the HTTP method decides which operation runs. Deletion has a restriction: an External Key can't be deleted while the organization's Workspace Policy lists it as an allowed key. That case produces the error `external_key_in_workspace_policy` with HTTP status 400.